Putting a workspace on a telemetry destination's list can either start or stop the delivery of that workspace's spans. If the destination's list type is "include", the addition makes spans from the workspace start arriving; if the type is "exclude", the addition makes them stop. Both cases are logged under one activity type in the Compliance API's `GET /v1/compliance/activities` feed, `platform_telemetry_destination_workspace_added`, so the list type is what determines the outcome of a given event.